Whenever an eval run is cut off, the engineer behind a natural-language-to-SQL tool deletes the partial output and starts over, afraid that a second launch would record some questions twice. On a large question set, that habit costs hours.

It isn't needed in `/claude-api hillclimb`, the loop that tunes a Claude app against a fixed eval. The eval runner's resume is idempotent at the (case, rep) level, where a case is one test prompt and a rep is one repetition of it. Launching the same command again picks up where the earlier run stopped.

Two situations call for this. One is a background runner that was stopped at its `timeout`. The other is a finished run whose `vN/results.jsonl` holds fewer than the expected N×R rows. In both, the engineer leaves the round's files in place and has the identical command re-launched.